**Q: Once the containers are up, does the mcp-tunnels plugin just stop, or does it show me how to use the thing?**

It continues through to actual use. In the seventh step of `/create-docker-mcp-tunnel`, the mcp-tunnels plugin brings the container stack up and verifies it by checking the proxy logs and the tunnel logs. The eighth and last step is calling the server from Claude. There the command shows you how to reach the tunneled MCP server from two places: Managed Agents and the Messages API. You finish with a running stack and instructions for both ways of calling it.